**`ConvertBitmapToBitmapSource` (Zoom plugin, WPF sample fix)**

`ConvertBitmapToBitmapSource(Bitmap bitmap)` is the method that the Zoom plugin's Video SDK Windows guide recommends for WPF apps. It returns null for a null bitmap. Otherwise it gets a handle with `bitmap.GetHbitmap()`, builds a `BitmapSource` from that handle, calls `source.Freeze()`, which gives cross-thread safety in WPF, and returns the result.

```csharp
[DllImport("gdi32.dll")]
private static extern bool DeleteObject(IntPtr hObject);

private BitmapSource ConvertBitmapToBitmapSource(Bitmap bitmap)
{
    if (bitmap == null) return null;
    
    IntPtr hBitmap = bitmap.GetHbitmap();
    try
    {
        var source = System.Windows.Interop.Imaging.CreateBitmapSourceFromHBitmap(
            hBitmap,
            IntPtr.Zero,
            Int32Rect.Empty,
            BitmapSizeOptions.FromEmptyOptions());
        source.Freeze();
        return source;
    }
    finally
    {
        DeleteObject(hBitmap);  // Prevent GDI handle leak
    }
}
```